**Q: Linux admin here. Can Claude Code isolate its subprocesses, and can I cap how many scripts a session runs?**

Claude Code 2.1.98 added a control for each. The first is subprocess sandboxing with PID namespace isolation, meaning that subprocesses get a separate space of process IDs. It has two conditions: the platform is Linux, and the environment variable `CLAUDE_CODE_SUBPROCESS_ENV_SCRUB` is set. The second is a new environment variable, `CLAUDE_CODE_SCRIPT_CAPS`, which limits script invocations per session. So use `CLAUDE_CODE_SUBPROCESS_ENV_SCRUB` for the isolation and `CLAUDE_CODE_SCRIPT_CAPS` for the cap.